Before her nonprofit's staff connect anything new to Claude, Adaeze, the volunteer IT coordinator, writes up an inventory of what it can do. A colleague wants to handle contracts and PDFs from chat, so Adaeze needs a count of the available actions and the names of those touching accounts and files.

The Lumin plugin on the Claude marketplace lists 16 tools, the named operations it makes available to Claude. Two concern the account and the workspace:

- `get_lumin_user_information`
- `get_workspace_info`

Three are file and document tools:

- `upload_file_to_lumin`
- `lumin_markdown2pdf`
- `search_lumin_documents`

The other eleven tools on the list deal with templates, signature requests and agreements. Adaeze can record 16 as the total and copy these five names exactly as written, noting that only `lumin_markdown2pdf` among them begins with the `lumin_` prefix.